**I assumed an MCP server remembers who my client is from the connection. Why does every request repeat the version and capabilities?**

Because the server isn't meant to depend on the connection for that. In Model Context Protocol (MCP) version 2026-07-28, each client request describes its sender in the `_meta` object of its params, so the server can identify the client without relying on connection state.

Two fields appear on every request: `io.modelcontextprotocol/protocolVersion` and `io.modelcontextprotocol/clientCapabilities`. A third, `io.modelcontextprotocol/clientInfo`, is normally there too. It carries the client's name and version, and clients should include it unless configured not to.

This holds across methods. A `tools/list`, a `tools/call` and a `subscriptions/listen` request all carry the same `_meta` fields, so don't drop them after the first request.